**`disabledMcpjsonServers`, `--setting-sources` and `settingSources`**

`disabledMcpjsonServers` is a Claude Code setting that blocks a project-scoped Model Context Protocol (MCP) server from `.mcp.json` in every permission mode. It matters in sessions that load such servers with no approval prompt, including `claude -p` runs, Agent SDK sessions, and cloud sessions outside a project's threads. A broader alternative is to exclude project settings entirely, using the `--setting-sources` flag or the Agent SDK's `settingSources` option.